**Screen reader mode in Claude Code: flat text output**

Screen reader mode is an opt-in Claude Code feature that replaces the visual terminal interface with flat text for screen readers such as VoiceOver and NVDA. With the mode on, the interface chrome is drawn without box-drawing characters, and no cue depends on color alone. Content that hasn't changed is not redrawn, and progress spinners appear as static text. To try it for one session, run:

```bash
claude --ax-screen-reader
```